Writing a signed request by hand, a backend contractor for an online bookstore reaches the part of the signing string that asks which AWS service is being called. He is about to guess at a name, since all he wants is to give a customer-inquiry session a readable label.

For Managed Agents Update Session (beta) on Claude Platform on AWS, the service name is `aws-external-anthropic`. It is the last colon-separated part of the SigV4 signing string that curl's `--aws-sigv4` option receives, and it is the same name that opens the hostname:

```bash
curl https://aws-external-anthropic.$AWS_REGION.api.aws/v1/sessions/$SESSION_ID \
    --aws-sigv4 "aws:amz:$AWS_REGION:aws-external-anthropic"
```

This fragment shows only the URL and the signing option; a full call adds credentials, headers and a body. SigV4 is the AWS request signing scheme used here instead of an Anthropic API key, and `$AWS_REGION` appears in both the host and the signing string.